To get Anthropic's slash commands and skills for marketing work, a user first adds the marketplace that hosts them and then installs the plugin itself. The marketplace is Anthropic's GitHub repository, added with this command:

```bash
claude plugin marketplace add anthropics/knowledge-work-plugins
```

Once that has run, a second command installs the Marketing plugin by its identifier, `marketing@knowledge-work-plugins`:

```bash
claude plugin install marketing@knowledge-work-plugins
```